Testing a telemetry destination on Claude Platform on AWS with `POST /v1/organizations/telemetry_destinations/{id}/test` is permitted separately from editing it, through the IAM action `TestAccountTelemetryDestination`. On `/v1/organizations/telemetry_destinations/{id}`, `GET` requires `GetAccountTelemetryDestination`, `POST` requires `UpdateAccountTelemetryDestination`, and `DELETE` requires `DeleteAccountTelemetryDestination`. For the collection `/v1/organizations/telemetry_destinations`, listing by `GET` takes `ListAccountTelemetryDestinations` and creating by `POST` takes `CreateAccountTelemetryDestination`. The namespace is `aws-external-anthropic`, and each call is a Management (control-plane) event in CloudTrail.